Two tools sit side by side in Lena's research assistant: one searches the web, and the other stores and recalls the agent's own notes. She wants MCP clients to know that the notes tool never reaches beyond its own store.

The `openWorldHint` annotation in the TypeScript Agent SDK expresses that difference. A value of `true` means the tool interacts with external entities, as web search does. A value of `false` means the tool's domain is closed, as with a memory tool. The default is `true`, so the notes tool needs an explicit setting in the last argument of `tool()`:

```typescript
{ annotations: { openWorldHint: false } }
```

Her search tool can keep the default or state `openWorldHint: true`. Like the other tool annotations, this one is an optional hint that clients should not rely on for security decisions.